# How to Validate the Entra Token on a Claude for Office Bootstrap Endpoint

A bootstrap endpoint is an admin-hosted HTTPS handler that returns per-user configuration to the Claude for Office add-in. If the add-in's manifest sets `entra_sso=1`, each request carries an Entra JWT as a Bearer token, and the handler must validate it before trusting it. These steps follow the `bootstrap` command of Anthropic's claude-for-msft-365-install plugin.

1. **Pick a library.** Use `jose` on Node, `PyJWT` + `cryptography` on Python, or `Microsoft.IdentityModel.Tokens` on .NET. The plugin's warning is direct: "Hand-rolled JWT verification is where security bugs live."

2. **Verify the signature.** This needs Microsoft's JWKS, the published signing keys, at `https://login.microsoftonline.com/<TENANT_ID>/discovery/v2.0/keys`.

3. **Check the issuer and expiry.** Accept only an `iss` of `https://login.microsoftonline.com/<YOUR_TENANT_ID>/v2.0` and reject other tenants. Let the library confirm that `exp` has not passed.

4. **Check the audience, which depends on the manifest.** By default `aud` is the add-in's app ID, `c2995f31-11e7-4882-b7a7-ef9def0a0266`. If the manifest sets `graph_client_id`, expect your own app's GUID instead.

5. **Adjust for `entra_scope`.** With that manifest key set, the Bearer is an access token, not an ID token. Its `aud` must equal your API's Application ID URI, `api://<guid>`, and not the client GUID. Confirm too that `scp` contains the scope or scopes you defined; it is a space-delimited list when `entra_scope` names more than one. The signature, `iss`, `exp` and `oid` handling do not change.

6. **Look the user up by `oid`.** This claim is the user's stable object ID. The email claims, `upn` and `preferred_username`, can change, while `oid` does not.